The bike-share app that Priya maintains has a function that counts free docks at a station. She described it to her Claude Managed Agents (beta) agent as a tool and expected Anthropic to execute it. The agent asked for a dock count and then did nothing further.

That is how custom tools work: your own code runs them. The exchange has two events. First the agent emits `agent.custom_tool_use`. It then waits until something on your side posts the matching `user.custom_tool_result`.

Priya therefore needs a program that picks up the first event, calls her dock function and sends the answer back as the second. If the agent uses a self-hosted sandbox, the worker running in that sandbox can be this program, provided the dock tool is registered with it.